**Resuming paused JWKS polling**

Repeated failures to fetch an OIDC issuer's JWKS (its signing key set) lead Anthropic's poller to pause for that issuer in Claude API workload identity federation. Recovery has two steps: fix the upstream JWKS endpoint, then POST `jwks_polling_disabled: false` to the issuer update endpoint. You may need a Console session for the second step when the issuer backs a rule scoped to anything besides `workspace:developer` or `workspace:inference`. The pause shows up on the `FederationIssuer` object as a timestamp in `jwks_polling_disabled_at`.